**`max_tokens` includes thinking tokens in batch requests**

`max_tokens`, set in the `params` of each request in a Claude Message Batch (`POST /v1/messages/batches`), is the maximum number of tokens to generate before stopping. That limit covers more than the visible reply. When the request uses the `thinking` parameter to configure Claude's thinking, the thinking tokens count toward `max_tokens` as well. A request with `max_tokens` set to 1024 therefore draws its thinking tokens from those same 1024 tokens.